Dev studies which questions colleagues bring to Claude so that he can plan training sessions. His collector is filling with long answers he never reads, although only prompts were selected for capture.

In Claude Desktop on 3P (third-party deployments), the `userPrompts` category of `otlpContentCapture` also sends Claude's responses. To get prompts alone, leave `rawApiBodies` out of the list. Then set `OTEL_LOG_ASSISTANT_RESPONSES` to `0` in the `env` block of the highest-priority Claude Code managed settings, not in a per-user Windows registry policy:

```json
{
  "parentSettingsBehavior": "merge",
  "env": { "OTEL_LOG_ASSISTANT_RESPONSES": "0" }
}
```

The `parentSettingsBehavior` line matters, because without `"merge"` in those settings Claude Code can drop Claude Desktop's restrictions. Dev's administrator must update all devices first, since an older version still sends responses.